**I'm rebuilding the Security posture page's labels in our own tool by capitalizing `rating` from the Compliance API. That's a one-to-one mapping, right?**

It holds except in two cases.

First, a manual control that nobody can attest to has `status` `attestation_not_enabled`. The API rates it `not_attested`, while the page labels it Descriptive. You can correct for this one by checking `status`.

Second, an automatic control with a failing check and a Completed attestation in effect comes back with `status` and `rating` `failed`, while the page shows Passed. The response never shows a Completed attestation on an automatic control, so `attestation` is `null` for that entry. The Activity Feed records those attestations if you need to identify the affected controls.